**Q: Since the tutorial's MCP client is C#, it can only run .NET servers, right?**

No. The C# Model Context Protocol (MCP) client tutorial supports Python, Node.js and .NET servers. This function picks the launch command from a single command-line argument:

```csharp
static (string command, string[] arguments) GetCommandAndArguments(string[] args)
{
    return args switch
    {
        [var script] when script.EndsWith(".py") => ("python", args),
        [var script] when script.EndsWith(".js") => ("node", args),
        [var script] when Directory.Exists(script) || (File.Exists(script) && script.EndsWith(".csproj")) => ("dotnet", ["run", "--project", script, "--no-build"]),
        _ => throw new NotSupportedException("An unsupported server script was provided. Supported scripts are .py, .js, or .csproj")
    };
}
```

A `.py` file runs under `python` and a `.js` file under `node`. An existing directory or existing `.csproj` file runs with `dotnet run --project <script> --no-build`. Anything else, including zero arguments or more than one, throws the `NotSupportedException`.